# Worked example: switching Kubernetes runners to the Agent Proxy egress rule

A team runs Claude Code self-hosted runners in the `claude-runners` namespace: a Deployment, plus Jobs started by its `spawn-runner` hook. It is adopting the self-hosted Agent Proxy (public beta), and its test runner has passed its check.

The team stops the orchestrator first, so it launches nothing new. Deleting the Deployment's pods would not work, since Kubernetes replaces them, so the Deployment is scaled to 0 replicas. The hook's Jobs are stopped too. Running sessions are interrupted. Every runner and orchestrator without the proxy's address is included, because any runner in the environment can take a session.

After applying the `claude-runner-egress` policy, the team blocks pods that lack the `egress: agent-proxy` label. It first moves the orchestrator, the proxy pod and other workloads out of the namespace, because this policy cuts them off from DNS, the Kubernetes API and the Anthropic API:

```yaml
apiVersion: networking.k8s.io/v1
kind: NetworkPolicy
metadata:
  name: claude-runner-default-deny
  namespace: claude-runners
spec:
  podSelector: {}
  policyTypes: [Ingress, Egress]
```

The hook's policy check gains the new name after the existing one:

```bash
timeout 10 kubectl -n claude-runners get networkpolicy claude-runner-egress claude-runner-default-deny >/dev/null || { echo 'egress policy check failed or timed out' >&2; exit 1; }
```

The team verifies that no other policy allows these pods more, counting cluster-wide policies and the network plugin's own.

Replacements start only under the rule, from the new pod template, and the orchestrator for on-demand runners restarts with the proxy's address. The team sets its Slack channel's environment, then runs each kind of session it serves that the Claude Tag bundle applies to, from Slack or claude.ai/code. An API call that needs a bundle credential is included and has to succeed.